**Q: I registered exactly one custom tool, yet my log of tool calls shows something named `ToolSearch`. I never defined that. Did I break my setup?**

Nothing is broken. Tool search, the Claude Agent SDK feature that loads tools on demand, is on by default. With it, a custom tool's schema can be deferred until Claude needs it, and the `ToolSearch` call is Claude loading that deferred schema. Code that prints every tool call, meaning each `ToolUseBlock` in Python or each `tool_use` block in TypeScript, may therefore show `ToolSearch` alongside a call to your own tool, such as `convert_units` on a unit converter server. The call may or may not show up, so don't write logging or checks that assume your tool is the only name in the output.